"OAuth-only" describes the parts of Anthropic's Admin API that refuse API keys, including `sk-ant-admin...` Admin API keys. The label covers the endpoints for service accounts, federation issuers and federation rules. Each needs an OAuth token with the `org:admin` scope, which the default SDK client and the `ant` CLI read from `ANTHROPIC_AUTH_TOKEN`. Requests that create, change or delete a telemetry destination carry the same requirement.